**When small words drown out the important one**

Lena wrote a homemade lookup for a veterinary clinic's handbook. It gives one point for every query word found in a page, so pages full of "a" outrank the single page that names the vaccine lot she typed.

BM25 (Best Match 25), a popular lexical search algorithm for RAG (retrieval-augmented generation) systems, doesn't score all words equally. It counts how often each query term appears across all documents, then gives higher importance scores to the terms that appear less frequently. The Claude Academy course "Building with the Claude API" illustrates this with the query "a INC-2023-Q4-011". The common word "a" might appear 5 times and gets low importance. The specific term "INC-2023-Q4-011" might appear only once and gets high importance. With BM25 in place of Lena's point count, her rare lot number becomes the heavily weighted term.